Work that can wait is usually a candidate for batching on the Claude API, but that saving is unavailable once the work runs as a Claude Managed Agents session. Because a session keeps state and is interactive, no batch mode exists for it. A cost estimate for Claude Managed Agents should therefore leave out the Batch API discount, however little the timing of the task matters.